After a long parental leave, a backend developer found two old background jobs listed in Claude Code that would no longer open. One was obsolete. The other, a dependency audit, was worth running again.

Both were background sessions whose saved conversations are no longer on disk, and Claude Code has a command for each wish:

```bash
claude rm <id>        # deletes the row
claude respawn <id>   # runs the original prompt again
```

He takes each ID from the refusal message. For the audit, `claude respawn` starts a fresh conversation from the session's original prompt; it doesn't bring the old conversation back. For the obsolete job, `claude rm` deletes the row. Deletion has an exception: in certain kept cases, `claude rm` leaves both the row and the session's worktree in place and names the reason.